# The life of an OAuth token for a managed MCP server in Claude Desktop

A managed MCP server is one that an administrator configures for Claude Desktop users. After a user signs in to it, the token stays on that user's device, encrypted with the operating system's secure storage. Claude Desktop refreshes it in the background ahead of its expiry.

## When secure storage is missing

In three situations the tokens live only in memory, and the user signs in again at every app start:

- a Linux device without an unlocked keyring, in Claude Desktop 20.10192.0 or later
- a Mac whose keychain can't be opened, in 20.12914.0 or later
- Windows while secure storage isn't available, also in 20.12914.0 or later

## Getting a refresh token

Claude Desktop adds the `offline_access` scope so that the authorization server issues a refresh token. It does this under two conditions: the authorization request already carries a scope, and the authorization server's metadata lists `offline_access`. The keys `oauth.scope` and `oauth.appendOfflineAccess` let an administrator change the scopes.

## How a sign-in ends

Editing the entry's `url` or `oauth.scope` requires users to sign in again. Users also see **Reconnect** if the authorization server rejects the refresh token or the client, with errors such as `invalid_grant` or `invalid_client`, or if an access token from a browser sign-in expires and no refresh token exists.

Refresh token rotation adds one risk. A refresh request that gets no reply in time can end the user's sign-in when the authorization server offers no grace period. An authorization server that rotates refresh tokens should therefore go on accepting the previous one for at least 30 seconds.